A master's student has unlabeled cells and little time to train anything on a large atlas. She asks where ready-made cell labeling models can be found and how to load one.

According to the label transfer guide of the scvi-tools skill, in the bio-research plugin of Anthropic's knowledge-work-plugins repository, scvi-tools maintains pre-trained models on HuggingFace at huggingface.co/scvi-tools. A model is fetched with `hf_hub_download` from `huggingface_hub` and loaded as a scANVI model, with her unannotated data passed as `adata_query`. The guide's example uses the repository name `scvi-tools/example-model`.

```python
from huggingface_hub import hf_hub_download

model_path = hf_hub_download(
    repo_id="scvi-tools/example-model",
    filename="model.pt"
)

model = scvi.model.SCANVI.load(model_path, adata=adata_query)
```

The guide also notes that many published atlases provide pre-trained models. Those load through the same method, as in `scvi.model.SCANVI.load("atlas_model/", adata=adata_query)`.